**Does a federated token borrow my own user's identity? I'd rather our inference worker not run as me.**

It doesn't. In Claude Platform's Workload Identity Federation (WIF), a federated token acts as a service account, a non-human identity whose ID begins with `svac_`. Make one for the worker through the Admin API and set `organization_role` to `developer`. With the Python SDK and an `org:admin` OAuth token:

```python
import anthropic

client = anthropic.Anthropic()

service_account = client.organization.service_accounts.create(
    name="inference-worker", organization_role="developer"
)
print(service_account.id)
```

The response is the new account, with fields including `id`, `name`, `organization_role`, `created_at`, and `"type": "service_account"`. A federation rule can then name that ID as its target, so that matching tokens from your identity provider act as the worker's account.